The Claude Code extension for VS Code accepts four kinds of access. It works with a claude.ai subscription, with a Claude Console account (where you pay for API usage), with a third-party provider such as Amazon Bedrock, Google Cloud's Agent Platform, or Microsoft Foundry, and with a Claude apps gateway run by your organization.